A developer who sends the same JSON schema to two Claude models may meet different responses, schema rules, complexity limits or schema caching. The dividing line is the version number. Models numbered 5.5 or lower, such as Claude Fable 5.2 and Claude Haiku 5.5, sit on the earlier side, and Claude Mythos Preview belongs there too. The feature affected is structured outputs on Claude Platform, in both of its forms: JSON outputs, where Claude's response follows a schema, and strict tool use, where a tool is marked `strict: true`.